**Who decides how many tools a search brings back, me or Claude?**

*New to the tool search tool on the Claude API. In one run I got five tools from a search, and in another I got more. What controls that?*

Claude does, through a `limit` field in the input it sends to the search. When Claude leaves `limit` out, a search returns up to 5 matching tools, which is the default. When it includes `limit`, the value can be any integer between 1 and 10,000, so a search can be narrowed to a single tool or widened to a large group. Keep in mind that each definition a search loads into context is counted as input tokens, just like a tool definition you send up front.